**Doesn't federation take over once its variables are set?**

*I injected `ANTHROPIC_FEDERATION_RULE_ID` and the other federation variables into my container. I figured my old key would be ignored now, so I left it there. That's fine, right?*

No. The Anthropic SDK ranks `ANTHROPIC_API_KEY` higher than the tiers for Workload Identity Federation (WIF), which authenticates workloads to the Claude API with short-lived tokens from your identity provider. A key left in the environment therefore overrides federation, and it does so silently, so your workload is still on the static key.

To complete the move to WIF, unset `ANTHROPIC_API_KEY` in every place the workload runs. Check the container environment, your CI secrets and any shell profiles. Running `ant auth status` afterward shows which credential source won.